**`code_execution` container data: kept how long? ZDR or HIPAA eligible?**

Up to 30 days, and no to both. When a Claude API request to `/v1/messages` uses the code execution tool (`code_execution`), the code runs in a persistent container, and the container's data is retained for up to 30 days. The tool is not eligible for zero data retention (ZDR), whether that is Legacy ZDR or the beta Enterprise Frontier Safeguards arrangement (EFS ZDR). It is not eligible for HIPAA readiness either, so protected health information must not be sent through it.

For comparison, the client-side bash tool (`bash`) runs in your own environment and is eligible for both ZDR and HIPAA readiness.